Sending the same tool call a second time is something that a member or Claude sometimes has to do on a Claude Enterprise MCP tunnel. The cause is that the tunnel client's connections close as a matter of routine, whatever the hour, and any call underway at that moment can fail. The longer a call runs, the greater its exposure. Make slow tools safe to repeat so that they tolerate these interrupted calls.